Just-in-time session creation is how the Zoom Video SDK starts sessions, according to the `build-zoom-video-sdk-app` skill in the partner-built Zoom plugin (anthropics/knowledge-work-plugins). Sessions are not created in advance. A session does not exist until someone joins it, and the first participant's join is what creates it. Unlike Zoom Meetings, a Video SDK session has no numeric meeting ID. The skill flags this creation model as important.